CONNECTORS.md is the file that the README of Anthropic's Enterprise Search plugin points to in two situations: when a reader sees unfamiliar placeholders, and when they need to check which tools are connected. The placeholders are names such as `~~chat`, `~~email` and `~~cloud storage`, which the README uses to refer to categories of tool. The plugin is part of the knowledge-work-plugins repository on GitHub.